A retired version of Anthropic's zero data retention (ZDR) eligibility list can't be used for marking end customers on Claude Platform. Marking is a beta user profile update (`platform-efs-attestation-2026-11-05`) that names a list version in `eligibility_list_id`. When that `elst_` ID belongs to a version Anthropic has retired, the request returns a `400` error. Match the end customer against the newest version, then mark them using the ID of that version.